Writing and optimizing code is an area where engineers at one design and collaboration company responded strongly to an AI tool. Anthropic, reporting on this customer, describes what they gave as "overwhelming feedback about Claude's excellent capabilities" and files the work under the heading of code generation. The engineers work at Canva, which made Claude for Work available to its teams.